The JSON body of a Claude API beta header error has three top-level keys: `type`, `error` and `request_id`. It comes with HTTP `400` when `anthropic-beta`, the header for experimental features, holds an invalid or inaccessible name.

```json
{
  "type": "error",
  "error": {
    "type": "invalid_request_error",
    "message": "Unexpected value(s) `invalid-beta-name` for the `anthropic-beta` header. Please consult our documentation at platform.claude.com/docs or try again without the header."
  },
  "request_id": "req_011CcnGfC9fELffo2EALu4Wd"
}
```

Top-level `type` is `"error"`. The `error` object nests its own `type` and a `message`, while `request_id` identifies the request.